**Q: I honestly can't tell whether the pricier Claude tier is worth testing in my cost search. In or out?**

In. The cost-plausibility screen, which picks the tiers for the grid of model tiers (rows) and effort levels (columns), is one-sided by design, because the two mistakes cost different amounts.

Wrongly including a tier is cheap. The first probe is that tier's cheapest cell, low effort. A fail against your quality floor also prunes a whole column, since lower tiers at that effort are presumed to fail too.

Wrongly excluding a tier is silent. Only the on-fail extension trigger can catch it: when the top row's low-effort cell fails and that row's passing cells price near the excluded tier, you probe the excluded tier's low-effort cell before stopping.